**`settings_document_limit_exceeded`**

`settings_document_limit_exceeded` is an HTTP 400 error code from Update Claude Code Managed Settings Configuration, a beta Claude API endpoint for Claude Enterprise organizations. It means that the organization has reached its limit of settings documents, a count that includes unused ones. An owner can remove unused documents in claude.ai. Deleting a group's settings or clearing the default settings also frees a document, provided nothing else uses it. None of these remedies works once the organization has also reached its settings history limit.